**Decision guide: which Claude for Nonprofits example matches your situation?**

Claude Academy's "Claude for nonprofits" collection includes examples under the heading "See Claude for Nonprofits in action." Four of them center on one staff member with one specific problem, so you can choose by finding the situation closest to your own.

| Your situation | Example to open | Who it follows |
|---|---|---|
| You are new to Claude and want it to know where your organization keeps things | "Teach Claude where your nonprofit keeps everything" | An operations lead, new to Claude, who asks it to learn where everything is kept |
| A year-end campaign is coming and nobody on staff does marketing | "Plan a year-end campaign with Claude" | An operations lead planning the campaign on five hours a week |
| You have a position to fill | "Hire and onboard a new team member with Claude" | An operations manager with an open seat for a development associate |
| You are unsure whether donor information can go into Claude | "Check your AI use policy with Claude" | A development associate with thank-you letters to write |

A few details help separate them. The first example is built on telling Claude once where things live. The hiring example does not stop at recruitment: it runs from the open role through the first 90 days. The policy example starts from the question "Can I put our donor list into Claude?" and the timing matters, because the associate asks before she connects any tools or shares the list.